**Why agents are hard to evaluate: the argument behind Anthropic's "Evals for AI Agents" webinar**

An eval is an evaluation of how well an AI product performs. Anthropic's description of its webinar "Evals for AI Agents: How Product Builders Get the Most Out of Every New Model" argues that this work has become difficult because of what is now being shipped. The products people are shipping, it says, "aren't single prompts." They are agents, and an agent calls tools, retrieves context and takes several steps before a customer sees any output. Each of those steps has its own way to fail.

The same description states the practical symptom: most teams that ship AI agents are unable to tell whether a new model actually makes their product better.

The webinar's three learning goals address both the difficulty and the symptom. The first concerns single-turn evals, meaning evals that cover only one turn. The session explains why these miss most of what goes wrong in an AI agent and what a team should measure instead. The second goal is about getting started: viewers learn how to build a first eval set, the collection of cases used for evaluation, from real production failures. The third goal returns to the question of new models, teaching how to decide quickly whether a new model release is worth adopting for a given product.